**`hostPattern` and `pathPattern` sources in Claude Code policy lists**

`hostPattern` and `pathPattern` are marketplace source types for the `strictKnownMarketplaces` allowlist and the `blockedMarketplaces` blocklist. A `hostPattern` source has one field, also named `hostPattern`, and it allows or blocks `github`, `git`, and `url` sources whose host matches. A `pathPattern` source has the field `pathPattern`, and it allows or blocks `file` and `directory` sources whose `path` matches. In `extraKnownMarketplaces`, both fail with `Unsupported marketplace source type`.